The `/config` menu in Claude Code received updated key behavior in version 2.1.72, released March 10, 2026. Three keys were given distinct jobs. Escape canceled the changes, Enter saved them and closed the menu, and Space toggled a setting. With this layout, leaving by Escape did not keep the edits.